**Q: What does confluent-skill-reviewer check a skill against?**

Four things. In the Streaming Skills Plugin, listed in the Claude plugin marketplace, `confluent-skill-reviewer` takes a Confluent agent skill in its repository and reviews it against:

1. the Agent Skills spec, found at agentskills.io
2. the Confluent conventions written in `CLAUDE.md`
3. the gates in the PR (pull request) template
4. the evals-as-contract rule

The scope is narrow: the listing's wording is "a Confluent agent skill in this repo", so the review applies to Confluent skills kept in that repository. For writing a new skill, the plugin has a separate one named `confluent-skill-creator`.